**`messages.stream()`, `content=` and server-side compaction as 1.x replacements**

`messages.stream()` takes over from `parse(stream=)` when a Claude API project upgrades to the `anthropic` Python SDK 1.x. Three related patterns break in the same upgrade. Bytes that were passed as `body=` are passed as `content=`. The `compaction_control` option is replaced by server-side compaction. Any `isinstance` check written against `Stream` has to be retargeted.

```python
# data is a bytes object
body=data      # 0.x
content=data   # 1.x
```